Whether Claude for M365 retains a full copy of an attachment on the device depends on the file type and the setting. An image, PDF, `.pptx`, or `.potx` attachment is kept. In Outlook, in a third-party platform deployment, or with code execution off, attachments of any type are kept. Files Claude downloads for its work, files of skills the conversation used, connector-returned files, and Claude's saved working data are retained too; they may contain document content, and in Outlook also Microsoft Graph email and calendar data. All of it goes into the IndexedDB database `claude-chat-history`.